**Sandbox startup compared: sessions with and without S3 resources**

In Anthropic's beta API, two session requests can involve starting a session's sandbox. One is Create Session (`POST /anthropic/v1/sessions`) when it includes `initial_events`. The other is Send Events (`POST /anthropic/v1/sessions/{session_id}/events`), which tries to start the sandbox if none is running, unless every event in the request is a `user.interrupt` event. What happens when the sandbox fails to start depends on the session's S3 setup. An S3 resource here means an `s3_mount` or `s3_object` resource.

| Request | Session with an `s3_mount` or `s3_object` resource | Session with no S3 resource and no S3 skills folder |
|---|---|---|
| Create Session with `initial_events` | It tries to start the sandbox without waiting, and the session is created even if the sandbox does not start. | It can wait for the sandbox and fail if the sandbox does not start. |
| Send Events | It does not wait, and it still succeeds if the sandbox does not start. | It can wait for the sandbox and fail if the sandbox does not start. |

A successful response in a session with an S3 resource therefore does not prove that the sandbox is running. Problems are reported through `session.error` events, which cover a failed mount, a failed copy, or a `working_directory` that cannot be created. These events can report other causes too.

Messages that such a session accepted, whether through `initial_events` or through Send Events, are kept when the sandbox does not start. The client should not send them a second time.